Claude's background memory review, which tidies saved notes on Pro, Max, and Ultra plans, keeps the lines it removes for up to 30 days, during which they may be restored, and then deletes them. A restore must be requested from Anthropic's support team within 14 days. After a user pauses or resets memory, the kept lines are usually deleted within a week. As with other deleted data, copies can remain in Anthropic's systems for up to 30 more days, or longer where the law or safety policies require.